**Newcomer question: when does an "eval-driven cost-reduction search" make sense for an app built on Claude, and when should I skip it?**

It fits when two conditions hold. Your central goal is lower cost at equal-or-better quality, and you already have an eval, a test that measures your app's quality. A typical occasion is a migration from an older model and prompt to a current one.

Without an eval, skip the search and use a no-eval cost checklist, which runs in this order: caching, input trimming, agent-loop hygiene, output, batch, effort, and the model last. The two approaches order their levers differently on purpose. An eval lets the search explore model and effort early, while a model swap made without one is the riskiest change available.